Mei, a data analyst comfortable with Python scripts, wants the shortest path from a cloned repository to asking an AI agent a question and holding its answer in a variable.

In the `agents` project of anthropics/claude-quickstarts, a reference implementation built on the Claude API, that takes two steps. She imports the `Agent` class and constructs it with `name`, `system`, `tools` and `mcp_servers`. Then she calls `run` with her prompt as a string.

```python
from agents.agent import Agent
from agents.tools.think import ThinkTool

agent = Agent(
    name="MyAgent",
    system="You are a helpful assistant.",
    tools=[ThinkTool()],
    mcp_servers=[
        {"type": "stdio", "command": "python", "args": ["-m", "mcp_server"]},
    ]
)

response = agent.run("What should I consider when buying a new laptop?")
```

Here `tools` lists local tools and `mcp_servers` lists MCP servers. The value that `agent.run` returns is stored in `response`.